**`"args": []` and `${CLAUDE_PROJECT_DIR}` in Claude Code hooks**

Adding `"args": []` to a Claude Code command hook switches it to exec form, which spawns the script directly without a shell and so avoids shell quoting entirely:

```json
{ "type": "command", "command": "/absolute/path/to/my-hook.sh", "args": [] }
```

This is one of the measures for a hook that reports "command not found". The other concerns how the script is referenced: use an absolute path, as above, or `${CLAUDE_PROJECT_DIR}`.